A hookify rule's `.local.md` file is where the rule is defined, so deleting that file deletes the rule. The README for hookify, an Anthropic plugin that creates hooks from markdown configuration files, shows the removal with `rm`:

```bash
rm .claude/hookify.my-rule.local.md
```

The helper command `/hookify:list` shows all rules.